**I just turned on Code Review and opened a test pull request, but no Claude check shows up at all. What settings should I go over?**

As an Owner or Claude Ship admin, open **Organization settings > Claude Ship** (https://claude.ai/admin-settings/claude-ship#code-review) and confirm two things for Claude Code's Code Review: the switch under **Review** is on, and your repository appears under **Repositories**. Then confirm that the Claude GitHub App has access to that repository.

If those are all in order and the **Claude Code Review** check run still hasn't appeared, look at the pull request itself. With automatic reviews, mark a draft ready for review. With **Manual (@claude review)**, comment `@claude review` to start the first review.